Enterprise Frontier Safeguards (EFS) has a restriction tied to protected health information (PHI). On Claude Platform, accepting the terms grants EFS access only to organizations that don't process PHI. Having a Business Associate Agreement (BAA) with Anthropic leaves that rule as it is. In addition, with a BAA, EFS is not currently available on Amazon Bedrock or on Claude Models on Google Cloud (Google managed). Offering EFS to customers is in beta.